**Getting setup help from inside Claude Code**

Help with Claude Code is available within the tool. For a how-to question, type it as a prompt, such as "what's the best way to structure my CLAUDE.md?" or "how do I set up hooks?", and Claude explains. When an installation or configuration problem needs diagnosing, and possibly fixing, the built-in setup checkup is `/doctor`. When a project needs a first version of its CLAUDE.md instructions file, the built-in command that generates a starter is `/init`.